Tabs along the top of a sports league's admin page divide Claude security controls by topic. The developer hard-coded the tabs, and a control that matches none of them is silently dropped.

Each control in Security posture results from the Claude Compliance API has a `section` string. The 10 current values are `identity_access`, `data_privacy`, `capabilities`, `connectors_integrations`, `chats_desktop_mdm`, `cowork_admin_console`, `cowork_desktop_mdm`, `claude_code_admin_console`, `claude_code_managed_settings`, and `healthy_adoption`. More can be added, and an unknown value should be treated as a section of its own.

Building the tabs from the data does that. In Python, with `posture` as the parsed response:

```python
tabs = {}
for control in posture["controls"]:
    tabs.setdefault(control["section"], []).append(control)
```

The page can keep friendly titles for the 10 known values and show the raw string for any new one.